Converting uploaded videos is handled by an agent that types terminal commands for a media-hosting site. Its maintainer is upgrading from Claude Sonnet 4.6 to Claude Opus 5.5 and wants the fixed token cost of terminal access.

On the Claude API this is the bash tool. Its definition adds 244 input tokens on Claude 4.6 and earlier models, and 325 on Claude 4.7 and later models and Claude Mythos Preview. The amount comes on top of the per-model tool use system prompt, which applies whenever any tool is present. With `tool_choice` of `auto`, the fixed total moves from 741 tokens (497 plus 244) on Claude Sonnet 4.6 to 611 (286 plus 325) on Claude Opus 5.5.

Variable costs follow: command output on stdout and stderr, error messages, and large file contents all consume more tokens, so verbose encoder logs are worth silencing.